Nothing at Ravi's gardening-app company has a set routine. Features begin from a quick chat, bug reports go to whoever notices them, and the numbers get reviewed when Ravi remembers.

Anthropic's Founder's Playbook for building an AI-native startup says the Launch stage, which follows the MVP stage, requires lightweight, repeatable product management processes that run without founder intervention to trigger or function. It advises using Claude to design them, and it names four subjects: how the product timeline and work cycles are structured, what a spec needs to include before Claude Code touches a feature, how bug reports get triaged and routed, and what the weekly metrics report covers and how it's distributed.

The playbook counts tasks that happen only when the founder remembers them as a sign of a founder bottleneck. Ravi would settle these designs with Claude before handing their operation to Claude Cowork.